An invoice-extraction tool built on the Claude API passes 92% of its eval at baseline, with a ceiling of 100%. The owner would ship a new prompt for a 5-point gain. The eval has 100 cases run twice each. Is it enough to decide?

The answer comes from placing the noise floor (the half-width of the paired-difference 95% confidence interval) beside two quantities. One is headroom, the ceiling minus the baseline: 8 points here. The other is the smallest improvement the owner would actually ship on: 5 points.

At 100 cases × 2 reps, a pass-rate noise floor is about ±7 points. That fits under the headroom but exceeds the 5-point shipping threshold. Exceeding either quantity means the eval lacks the resolution for the decision. The developer should tell the owner plainly now, with these numbers, and add signal, starting with more reps.